Two different back-end calls produce an identical result when you clear a Linked billing customer's links to one app. Each ends all of that app's connections on the customer's user profile, including one that the customer made after you stored your IDs. On `auth.claude.com`, that call is a revocation request carrying `user_profile_id`. On the Claude API, it is the unlink endpoint, `POST /v1/user_profiles/{id}/unlink`, where the path names the profile and `oauth_app_id` names the app by its client ID. Linked billing belongs to the Claude Platform OAuth beta.